**How does the token get onto MCP requests?**

*New to Claude Managed Agents. I stored my MCP server's token in a vault, but I never told the agent about it. How do its tool calls end up authenticated?*

The agent doesn't need the token. In Managed Agents, MCP tool calls (calls to capabilities exposed by a connected MCP server) are routed through an Anthropic-side proxy. That proxy fetches the credential from the vault, the store where Anthropic manages credentials on your behalf, and adds it to the outbound request. The token is never placed in the sandbox. Your part is to store the credential keyed by the MCP server's URL and to reference the vault through `vault_ids` when you create the session.